A freelance translator wants Claude to tidy up glossaries for one client, but worries that it might wander into another client's projects. In Claude Cowork, where Claude works on files on the user's behalf, the answer is the folder she points Claude at. That folder sets the boundary for what Claude can read, what it can write, and what it can delete, with deletion always requiring her confirmation first. No other safety step she can take has as much leverage as this one choice. If she points Claude at a folder holding only that client's glossaries, the other projects fall outside the boundary. If she points it at the parent folder that contains every client, all of that material becomes readable and editable. She should settle on the folder before writing the prompt.